When you reopen a live dashboard published from Claude Code, the first values on screen may be from your previous visit and change a moment later. The browser keeps a cache of the page's earlier MCP connector responses, displays those at once, and replaces them as new results arrive. Besides the fetch at load time, the page may update on a timer or through an on-page refresh control. This is how a connector-backed artifact behaves, a feature of Claude Code v2.1.209 and later on Pro, Max, Ultra, Team, and Enterprise plans.